**`read:desktop_config` and `write:desktop_config`**

`read:desktop_config` and `write:desktop_config` are the Admin API key scopes for a Claude Desktop deployment's configuration. The first lets a key read the configuration, and the second lets a key replace it. The Primary Owner selects them while creating the key under **Organization settings > API** at claude.ai. When neither scope appears as an option, the Primary Owner should confirm that they are in the right organization, meaning the one that holds the Claude Desktop deployment.